A configuration that fails the tasks is not worth making faster, so latency tuning should begin from one that can do the job. The Claude Cookbook's latency optimization notebook (November 2026) applies this reasoning when choosing among `claude-opus-5-5`, `claude-sonnet-5-5`, and `claude-haiku-5-5`. On its eval, Opus 5.5 answers most tasks correctly, and the remaining levers then work on bringing its latency down. The resulting baseline is `claude-opus-5-5` running at `medium` effort, which is that model's default.